Dreaming, a feature of Claude Managed Agents that reviews past agent sessions to find patterns and help agents self-improve, was launched by Anthropic on May 19, 2026 as a research preview. The same announcement made three other features available to developers building with Managed Agents: outcomes, multiagent orchestration, and webhooks. Anthropic said that these updates together make agents more capable at handling complex tasks with minimal steering.